**Q: Last I checked, the Claude lineup was Opus, Sonnet and Haiku. Is that the whole list, and how do I decide which one my feature should use?**

That list is missing one. The models to choose among for a job on the Claude Platform are Fable, Opus, Sonnet and Haiku. To pick one, run a simple evaluation on your own examples and weigh the cost and latency trade-off instead of guessing. The Claude Academy course Claude Platform 101 teaches this method right after the first API request, so you can practice choosing a model before moving on to building agents.